A finance analyst asks Kofi, an administrator, which AWS account and region hold the bucket that Anthropic writes their inference data to. Kofi keeps those details in a spreadsheet and suspects it is out of date.

He can read them from the Claude API instead. The beta Get External Storage endpoint, `GET /v1/organizations/external_storage/{external_storage_id}`, returns a `BetaExternalStorage` object for one bucket in the organization's own cloud account. In the documented example for an AWS bucket, the `provider_config` field holds four values:

```json
{
  "account_id": "111122223333",
  "bucket_name": "acme-safety-retention",
  "region": "us-east-1",
  "type": "aws"
}
```

`account_id`, `bucket_name` and `region` answer the analyst's question, and `type` is `"aws"` in this example. All four are strings there, including the account ID. Through Claude Platform on AWS, storage of type `aws` is looked up by its bucket ARN rather than an `estrg_` ID.